**Four ways to customize a knowledge-work plugin**

An operations director, Dele, has to tell five department heads what they can change in the role packages they use with Claude, and he wants a complete list before the meeting.

Anthropic's knowledge-work-plugins README gives four ways to make its plugins your own. The first is to swap connectors, the links from Claude to external tools, by editing `.mcp.json` to point at your tool stack. The second is to add company context by putting terminology, org structure and processes into skill files, which hold the domain knowledge that Claude draws on automatically. The third is to adjust workflows by modifying skill instructions to match how the team really works. The fourth is to build new plugins for roles and workflows not yet covered. The README offers these because the plugins are generic starting points that become much more useful once customized.